The WordPress Lead Generation & CRO - Automations.app plugin in the Claude marketplace ships with six skills. Between them they cover conversion rate optimization (CRO), forms built with Gutenberg and Elementor, blog lead magnets (offers given in exchange for a signup), exit-intent popups, missing form notifications, email follow-up and UTM attribution, which traces visits to their campaign through tagged links.